**Q: Claude Code `/usage` says `25%  Trim ~/code/api/CLAUDE.md · 49k tokens per request`. So trimming saves me 25%? Also my rows sum to 130%, is that a bug?**

No on both counts. That line comes from Recommendations, the list of suggested changes (one per row) in the plan usage breakdown shown on Pro, Max, Ultra, Team, and Enterprise plans. Every row begins with a share of your recent usage, and that share is always 10% or higher.

The 25% means the suggestion is relevant to a quarter of your recent usage. It is not a forecast of savings. As for the total, a single request can be counted under more than one row, so the percentages overlap and can exceed 100% when added together.